An amateur genealogist subscribes to several family history mailing lists. He wants those messages tagged, marked as seen and moved out of his inbox without touching them.

In Anthropic's Email Agent Demo, a listener's handler does this through `ListenerContext`, the object that provides actions on mail. Five methods take only an email ID: `archiveEmail`, `starEmail`, `unstarEmail`, `markAsRead` and `markAsUnread`. Two more, `addLabel` and `removeLabel`, take an email ID and a label name.

```typescript
await context.addLabel(email.messageId, "family-history");
await context.markAsRead(email.messageId);
await context.archiveEmail(email.messageId);
```

Each call is awaited. The demo's listener template passes `email.messageId` as the ID. To reverse a step, he has `removeLabel(emailId, "label-name")` for labels, `markAsUnread` for read status and `unstarEmail` for stars.